Zyte Web Data, also titled Zyte Web Data for Claude Code, is a plugin listed on the Claude plugin marketplace. According to its listing, it turns plain-English prompts into production-ready Scrapy spiders, a spider being the program in a Scrapy project that crawls a website and extracts data. The user describes the wanted data in ordinary language, and the plugin produces the scraping code. "Production-ready" is the listing's own description of that output.